**Is there a special sandbox I have to provision before Claude can call my tools from code? I'm just starting out and can't find a setup step.**

There is nothing to provision. Programmatic tool calling on the Claude API runs in the same containers as the code execution tool (version `code_execution_20260120` or later). A container is the sandbox where Claude's Python runs, and a new one is created for each request unless you reuse an existing one. The response reports it in the `container` field, which gives the ID and an `expires_at` timestamp:

```json
"container": {
  "id": "container_xyz789",
  "expires_at": "2026-01-20T14:30:00Z"
}
```

Store the `id`, since passing it back is how you reuse the container. Read `expires_at` with care: it is a shorter rolling value and doesn't report the container's 30-day limit.